Suppose a test run on Claude Fable 5.2 launches more subagents (helper agents started by the model) than the job required. The cause may be text written for an earlier model that still tells the agent to delegate. Such text is not always in the system prompt, since a skill or an agent file can carry it too. Developers should inspect all of these before the migration and, when over-delegation shows up in testing, cut whichever lines are unneeded. Anthropic calls these lines standing instructions to delegate.